**Champion Kit: "Bring people along" commands**

Under the heading "Bring people along", the Champion Kit plugin for Claude Code has two commands. `/champion-kit:climb` works out which step a teammate, the user or the user's team is on, and what to try next; the steps are the kit's own steps of AI adoption. `/champion-kit:faq` takes questions that keep coming up and turns them into an answer the team can find.